# Decision guide: band or pane for a Claude Code mod's question?

A Claude Code mod, a plugin that draws its own interface, can place content in the band above the prompt or in a pane. The two differ in who controls visibility and focus.

**Status the user may ignore: the band suits it.** In the terminal the user can collapse the band to one row. It then remains collapsed through `/clear` and reopens only when the user expands it or Claude Code starts again. Information that can go unseen for a session tolerates this.

**Something the user must answer: never the band alone.** A mod cannot expand a collapsed band, so a confirmation drawn only there could go unanswered. Offer it in a second place, such as a pane.

**A fallback without duplication: read the collapse state.** The `ui.render` hook, which returns what to draw, keeps running for a collapsed band. It can check `e.props.isCollapsed` and have the question appear elsewhere only while that state holds. The prop requires Claude Code v2.1.321 or later.

**Typed answers in a pane: plan for missing focus.** Opening a pane with `focus: true` from a command or a press asks for keyboard focus, and Claude Code agrees only when the prompt is empty and nothing else has it. If the user is typing, the pane opens without taking their keys. They can move in with Ctrl+X then Tab or with a click, and a terminal click needs fullscreen rendering.

**Wide content: respect the pane's limit.** The user resizes a focused pane with Ctrl+X then an arrow key, Left or Up for more room and Right or Down to give it back. Beside the transcript, growth ends at 45% of the terminal's width, so lay out forms and lists with that ceiling in mind.